**We keep effort at `high` on Claude because we're scared quality will drop. How would a test settle that?**

Run an effort sweep on your eval: same Claude model, same requests, only `output_config.effort` changed. Then read the shape of the results.

A flat curve, where pass rate holds as effort goes down, means the lower setting does this workload's work and you can use it. A steep curve, where pass rate falls noticeably at the lower setting, means `high` is earning its cost, and you now have a measured number to support it in place of a fear. Include a known hard case in the sample, and treat a difference of a task or two on a single run as noise.